A mistake made while setting up an MCP tunnel in Claude Enterprise can be fixed afterward. If setup stored the wrong domain or the wrong ID, that stored value can be corrected. If setup has to be run a second time, or an unused certificate authority (CA) needs to be revoked, the procedures for those two cases are grouped under the name setup repairs.